`get_schema_info(db_path)` is a Python helper in the Claude Cookbook guide "Text to SQL with Claude" (September 23, 2024) that reads the schema of a SQLite database for use in a prompt to Claude. It lists tables from `sqlite_master`, runs `PRAGMA table_info` on each one, and uses `col[1]` as the column name and `col[2]` as the column type.

```python
import sqlite3

def get_schema_info(db_path):
    conn = sqlite3.connect(db_path)
    cursor = conn.cursor()
    schema_info = []
    cursor.execute("SELECT name FROM sqlite_master WHERE type='table';")
    tables = cursor.fetchall()
    for (table_name,) in tables:
        cursor.execute(f"PRAGMA table_info({table_name})")
        columns = cursor.fetchall()
        table_info = f"Table: {table_name}\n"
        table_info += "\n".join(f" - {col[1]} ({col[2]})" for col in columns)
        schema_info.append(table_info)
    conn.close()
    return "\n\n".join(schema_info)
```